Jonas allows `git push` in Claude Code, but twice Claude has pushed while he was still on `main`. A fixed rule can't capture this, because the answer depends on the current branch.

A mod's `tool.check` hook, which runs when Claude Code decides whether a tool call may run, can look the branch up. It covers Bash and Monitor because Claude can run shell commands with either tool:

```javascript
on('tool.check', { tool: ['Bash', 'Monitor'] }, async ($, e, next) => {
  const decided = await next(e)
  if (!e.input.command?.includes('git push')) return decided
  const branch = await $.process.run(['git', 'branch', '--show-current'])
  if (branch.stdout.trim() !== 'main') return decided
  return { decision: 'deny', reason: 'Push from a branch other than main' }
})
```

On `main` the JavaScript hook denies the push even when a rule allows `git push`; other calls get their usual decision. It only matches command text, so it is a reminder for Claude. Blocking pushes to `main` for everyone requires protecting the branch on the Git host.